**Q: My instructions to Claude are already detailed. Do examples in the prompt actually add anything on a hard task, or are they just extra tokens?**

They add something. According to the evaluation set of the Claude Cookbook guide on retrieval augmented generation, published July 2, 2024 in the Claude 3 era, including examples in a prompt improves Claude's performance on complex tasks in three ways:

1. Examples reduce misinterpretation, because they give Claude better guidance and context.
2. They keep the structure and format of responses consistent.
3. They lead to more accurate outputs that are closer to what you wanted.

If your complex task is being misread, or its output format varies from one response to the next, those are the problems that examples are described as addressing.